A controller sees that the process plan and the finished-job records disagree on a milling operation. She wants to know how big the gap is and when it is large enough to raise a flag.

The quote-build skill in the Claude for Manufacturing plugin measures this whenever two or more rungs of its hours ladder exist for an operation. The highest rung is the basis, and each other rung is compared with it in code, for setup and for run separately:

```
variance = (other − basis) ÷ basis
```

Each result goes into the figures block. Any variance above the threshold is flagged. The threshold is the plant's own setting in its Plant context block, written as `Variance flag threshold: <percent>`. When the plant has set none, the skill uses 15% and labels it "default threshold, not plant-set".